**Q: I teach math and I don't have test scores handy, just a sense of where kids struggled. Is it worth answering the follow-up question about student data in the `k12-lesson-differentiation` skill?**

It is. The skill's math reference, part of the anthropics/k12-teacher-skills repository, says even informal teacher observation is useful signal for targeting the prerequisite warm-up. Its example of such an observation is "they froze when I showed them the area model".

The same reference calls this formative-assessment follow-up "the highest-stakes follow-up of any subject". Its reasoning is that in math, assessment data can change which type of scaffold is appropriate, conceptual or procedural, instead of merely refining an approach already chosen. Your notes could therefore change the kind of support the plan gives.